One-shot prompting with images means giving Claude a solved example before the real question, using multiple image-text pairs inside a single message. The Claude Academy course on Claude with Google Cloud's Vertex AI shows the layout below, where bracketed lines stand for the images. Supplying the example significantly improves accuracy on the target image.

```
[Image of 11 marbles]
The image above has 11 marbles in it.

[Image of 12 marbles]
How many marbles are in this image?
```